The `cancelled` array is declared on `SDKControlInterruptResponse`, the TypeScript Agent SDK's interrupt receipt, yet an app using the SDK's own interrupt method won't find it in a receipt. Messages are listed there when the `interrupt` control request sets `cancel_queued: true`, an option for clients that talk to the Claude Code control protocol directly (v2.1.219 and later). The SDK method that always leaves `cancel_queued` out is `interrupt()`.